`BetaManagedAgentsUserMessageEventParamsContentUnion` is the inner of two unions in a Claude Managed Agents user message built with the Anthropic Go SDK (beta namespace). It fills the message's `Content` slice, and its `OfText` field points to a `BetaManagedAgentsTextBlockParam`. The outer union, `BetaManagedAgentsEventParamsUnion`, fills the `Events` slice and points to the message through `OfUserMessage`.

```go
params := anthropic.BetaSessionEventSendParams{
    Events: []anthropic.BetaManagedAgentsEventParamsUnion{{
        OfUserMessage: &anthropic.BetaManagedAgentsUserMessageEventParams{
            Content: []anthropic.BetaManagedAgentsUserMessageEventParamsContentUnion{{
                OfText: &anthropic.BetaManagedAgentsTextBlockParam{
                    Text: "Explain the build script",
                },
            }},
        },
    }},
}
```